**My analytics Agent Skill has grown to 30-odd reference files, and a typical question touches one of them. Should I break it into smaller Skills to save tokens?**

Token cost isn't a reason to split it. Agent Skills give Claude on-demand file access, so it reads only the files a given task needs. A Skill can hold dozens of reference files, and when someone asks a question that requires just the sales schema, that schema is the single reference file Claude loads into the context window.

The other files remain on the virtual machine's filesystem and cost zero tokens for that task. Make sure the instructions in `SKILL.md` reference the files, since Claude accesses bundled files only when they are referenced.